**No timing data in my Claude API app. Where should the stopwatch code go?**

Put it in the runner for your eval, meaning the harness that runs your test tasks and checks answer quality. Where the application has no logging of its own, the other place for timing code is behind a flag. The same habit applies to settings you are only measuring: keep them in a test runner or behind a flag. Adding the code is free, but running it against the Claude API as a timed baseline makes real, billed calls, so settle the expected cost before that run starts.